A computer science student with a freshly wiped laptop wants to make his first open-source contribution, and he has picked the Anthropic Terraform provider. Before cloning anthropics/terraform-provider-anthropic, he wants to know what to install and how recent it must be.

Developing the provider has two prerequisites: Go and the Terraform CLI. Go can be installed manually by following https://go.dev/doc/install, and the Terraform CLI is available from https://developer.hashicorp.com/terraform/install.

The contributing guide, CONTRIBUTING.md, gives no Go version number of its own. The minimum version is whatever the `go` directive in the repository's `go.mod` file says. The student opens `go.mod`, reads that line, and makes sure the Go he installs is at least that version.